**Ten minutes before a client call**

A sales director has back-to-back calls and usually spends the gap searching each attendee's name to remember where things stood.

Meeting prep in the Claude for Outlook add-in does that gathering for him. He asks "Prep me for my 2pm" or "What's open with Dana before our call?" For his next event, Claude pulls the last thread with each attendee and any attached documents into a one-page brief. The brief shows the open items and what each person last said.

The add-in is generally available on Pro, Max, Team, and Enterprise plans and is not on Free. It runs in Outlook on the web and, with a Microsoft 365 subscription, in Outlook on Windows or Mac (macOS 13.3 or later). It is not supported on iOS or Android, so he cannot request the brief from his phone's Outlook app.